# Which Switch to Use: New Flags and Variables in Claude Code 2.1.299

Version 2.1.299 of Claude Code, Anthropic's agentic coding tool, added several command-line flags and environment variables. Each goal below is matched to its switch.

**If Claude should open mentioned files itself,** use `CLAUDE_CODE_DISABLE_FILE_MENTIONS`. With this environment variable, a file mentioned with `@` reaches Claude as a path to read with its file tools, and the file's contents are not passed along.

**If the attribution block should be removed,** use this variable:

```bash
CLAUDE_CODE_ATTRIBUTION_HEADER=0
```

The release added a field to that block in sessions behind a Claude apps gateway, and the variable removes the block. Turning it off in Claude Desktop's Code tab means setting the variable in the `env` of a Claude apps gateway's `code` policy.

**If a self-hosted runner's orchestrator needs time to wind down,** pass `--shutdown-drain-sec` to `claude self-hosted-runner orchestrator`. The value is a number of seconds. On SIGTERM, polling stops, and the poll in flight and the spawn hooks still running get up to that long to complete.

**If a plugin eval should run without certain built-in tools,** there are two choices. `claude plugin eval` takes a `--disallow-tools` flag, and an eval case can carry a `disallowed_tools` field. Both keep specific built-in tools, such as Agent, out of eval runs.